**Q: My whole thesis depends on a new cell type existing, and proper validation is about 2 years away. Does the risk assessment skill in Anthropic's Bio-Research plugin have any advice besides waiting?**

It does, and your situation matches its own example. The strategy is called "Move High-Risk Tests Earlier", and it asks whether a quicker, cruder test can be designed that answers most of what's needed. Instead of waiting 2 years to validate that a new cell type exists, the skill suggests three things to consider: using existing markers as a proxy, testing in a simpler model system first, or using computational predictions to increase confidence. This is the first of five strategies that the skill applies to high-risk assumptions, meaning those scored 4 or 5 on its 1-5 risk scale.